**Q: Can I just set `organization_id` in every Anthropic provider block to be safe, whatever the target? One template would be tidier.**

No, because the rule for `organization_id` in the Anthropic Terraform provider (`anthropics/anthropic`, in beta) depends on where the block points.

- On the Claude API, `organization_id` is required.
- With `platform = "aws"` (Claude Platform on AWS), the provider refuses it.
- With `platform = "google_cloud"` (Claude Models on Google Cloud, Anthropic managed), the provider refuses it as well.
- With `platform = "bedrock"` (Claude Managed Agents on Amazon Bedrock), leave it out.

That makes the Claude API the only target whose provider block carries an organization ID. A template that always includes the argument would be rejected on AWS and Google Cloud, and one that always omits it would lack a required value on the Claude API.